# Choosing the request form for Create Action URL: api.anthropic.com or Google Cloud

Create Action URL is the Claude API endpoint that makes a Verification Portal link for a user profile's end customer. It can be called on `api.anthropic.com` or on Google Cloud (Anthropic managed). The two forms differ in address and credential.

**If you call `api.anthropic.com`**, the bearer token is your Anthropic API key:

```bash
curl https://api.anthropic.com/v1/user_profiles/$USER_PROFILE_ID/action_urls \
    -H 'Content-Type: application/json' \
    -H 'anthropic-version: 2026-10-21' \
    -H "Authorization: Bearer $ANTHROPIC_API_KEY" \
    -d '{"action": {"type": "enroll_end_user"}}'
```

**If you use Google Cloud (Anthropic managed)**, the host is `claude.googleapis.com`, the path includes your project, and the bearer token is the output of `gcloud auth application-default print-access-token`:

```bash
curl https://claude.googleapis.com/v1/projects/$ANTHROPIC_GOOGLE_CLOUD_PROJECT/locations/global/claudeOrganization/invoke/v1/user_profiles/$USER_PROFILE_ID/action_urls \
    -H 'Content-Type: application/json' \
    -H 'anthropic-version: 2026-10-21' \
    -H "Authorization: Bearer $(gcloud auth application-default print-access-token)" \
    -d '{"action": {"type": "enroll_end_user"}}'
```

Several parts stay the same whichever form you pick. Both URLs end in `/v1/user_profiles/$USER_PROFILE_ID/action_urls`, where the variable supplies the endpoint's only path parameter, `user_profile_id`. That string names the profile the action applies to and looks like `uprof_...`. Both commands send `Content-Type: application/json` and `anthropic-version: 2026-10-21`, and both carry an identical JSON body.

When a script moves from the first form to the second, two things change: the part of the URL that comes before `/v1/user_profiles/`, and the value after `Bearer` in the `Authorization` header.